**I'm an organization owner. I want to delete my version of a connector that has the same name as one our tenant admin added. Does that take it away from my members completely?**

No, the tenant's version comes back. In Claude for Government, clicking the remove button next to a connector deletes it and withdraws it from every product when the change takes effect. If the deleted connector took priority over an inherited connector with the same name, the inherited connector applies again.

You can't remove a connector inherited from a level above. Unless a level above has locked the **Connectors** card, you can stop it from reaching your members with a same-name connector that has no products selected under **Apply to**.